`.claude/skills`, when it sits at the root of a GitHub repository, is where Claude Managed Agents (beta) looks for skills after the repo is mounted with a `github_repository` resource. Skills stored there load automatically. Discovery runs once per session and reads the repository state that was checked out when the session started. This behavior applies to cloud sandboxes only.